**`${user_config.*}` in Claude Code plugin hooks**

`${user_config.*}` references stand for a plugin's option values, and Claude Code substitutes them in plugin command hooks only in exec form, meaning `args` is set. The value is inserted into `command` and into each `args` element as a plain string, so no shell re-parses it. A shell-form plugin hook, one without `args`, whose `command` references `${user_config.*}` fails with an error instead of running. Before v2.1.207, shell-form plugin hook commands also substituted these values.